The Strava integration in the Claude marketplace lets users ask questions about their Strava performance, according to its listing. The listing names three example uses: helping to spot training patterns, suggesting improvements and cheering the user on. It leaves the range of uses open by adding "or whatever else you can dream up."